Whether an AI agent should fix the incidents it troubleshoots is a question each team will answer differently, Sachin Malhotra wrote in August 2026. Apart from feature-flag rollouts, the most common path on his Continuous Integration team at Anthropic is a pull request containing the fix, which the person on call reviews, merges and then deploys. The team also gets word when parts of its Kubernetes cluster should be drained or cordoned off and, on rare occasions, guidance on scaling infrastructure for a demand surge. All three kinds of help come from Claude Tag.